Going from a single target domain with a public structure to a shortlist of binder designs that is ready for design review is the job described in the Binder Gauntlet guide. The designs are de novo miniprotein binders, and selection among them is steered during the run by validation and developability checks. Those checks come from a Claude Code skill named `binder-gauntlet`, which can be found in Anthropic's life sciences marketplace, the GitHub repository `anthropics/life-sciences`.